The server chart's network policy, added by the Helm upgrade that enables the egress gateway for self-hosted Claude Managed Agents on Kubernetes, covers the servers' pods. It shuts port 9464, where metrics are served, so a Prometheus scraper needs its namespace set as `server.telemetry.prometheus.scraper.namespace` in `cma-server-values.yaml`. On port 8400, the API's port, the policy lets in every source. Network policies add up: one admitting policy is enough for a connection to pass, so a restriction of your own on 8400 no longer holds.